One folder, `infra/`, holds all the configuration for a museum audio-guide app, and its developer wonders how `ant apply .` will tell an environment from a vault there. `ant apply` (`ant` CLI 1.30.0 or later) creates Claude API resources from files, and while walking a directory it takes each file's kind from the first rule that matches:

1. A top-level `type` field.
2. The directory directly containing the file: `agents/`, `environments/`, `memory_stores/`, `deployments/`, or `vaults/`.
3. A file name beginning with the kind, so `infra/environment_staging.md` is an environment.

Rule three excludes vaults. Because other tools call their secrets files `vault.yml`, a name like `vault_staging.yaml` sets no kind. Move that file into `vaults/`, or label it:

```yaml
type: vault
display_name: Audio guide staging
```

Vault files need CLI version 1.34.0 or later.